**Homebrew and `go install` for `ant`**

Homebrew and `go install` are two ways to obtain `ant`, the command-line tool for the Claude API. Homebrew is the macOS option:

```bash
brew install anthropics/tap/ant
```

`go install` builds the CLI from source and requires Go 1.26.11 or later:

```bash
go install github.com/anthropics/anthropic-cli/v2/cmd/ant@latest
```

Either route ends with the `ant` binary installed.